**My job finished while I was holding a `wait` call. Do I answer the wait and then send the output in a separate message?**

Send them together. On the Claude API, a call to the wait tool gets an ordinary `tool_result` in your next `user` message, and late results (output from earlier async calls) go in that same message:

```json
{
  "role": "user",
  "content": [
    { "type": "tool_result", "tool_use_id": "toolu_02", "content": "A result arrived." },
    {
      "type": "tool_result",
      "tool_use_id": "toolu_01",
      "content": "227 passed, 1 failed: test_login"
    }
  ]
}
```

Here `toolu_02` is the wait call and `toolu_01` is the async call that finished. The wait call's own answer can never be a running result, so it doesn't carry `"status": "running"`.